A recorded user answer is the fallback safeguard for Claude Managed Agents clients whose scripts can reach API keys, Claude API access tokens or a self-hosted worker's cloud credentials. Such a script could send a `user.tool_confirmation` approving its own call, and the Python reference custom tool loop accepts the first processed confirmation from any sender. The client therefore stores its user's answer before sending it, and runs an `ask` call, one that needs approval, only when that stored answer allows it.